**Q: Our team is migrating to a new Claude Platform workspace. I'd like to keep my `ant` profile named `work` instead of making another. What's the full procedure?**

It takes two commands in Anthropic's `ant` CLI, in this order:

```sh
ant profile set workspace_id wrkspc_01... --profile work
ant auth login --profile work
```

The first command edits the saved config of the existing profile. The second mints a token for the new workspace. Skipping the login leaves the job half done, because `ant profile set` does not rebind credentials that were already issued. The token you hold stays bound to the old workspace, and the Claude API shows only the resources of a token's own workspace. Afterwards, `ant auth status` shows the active workspace, which lets you confirm the move.